"Archived" on a scheduled deployment in self-hosted Claude Managed Agents points to its agent. A scheduled deployment starts sessions on a schedule, and the server archives one whose agent is archived. The fix for this state is to create another scheduled deployment and give it an agent that is active. That differs from the paused state, where the deployment's creator corrects the error and unpauses the same deployment.